Kwame's weather-data vendor gave him a server address and a long secret string, with no login page. He wants Claude to query the data and wonders whether he must paste the secret into every chat.

The secret belongs in the setup of a Claude custom connector, which links Claude to a remote MCP server. When the server authenticates with an API key, bearer token or other fixed credential instead of OAuth, he adds that credential under Request headers while creating the connector. Claude then sends it on every request to the server. He finishes by clicking "Add" and following the same connection process as for directory connectors. Because custom connectors can reach services Anthropic hasn't verified, Kwame should do this only for a vendor he trusts.